An engineering manager keeps hearing recruiters describe good interviews with three adjectives that sound alike to him. He is hiring a data analyst and wants to know what each word asks him to do.

The interview-prep skill in Anthropic's human-resources plugin (GitHub repository anthropics/knowledge-work-plugins) defines all three among its interview design principles. "Structured" means asking the same questions of all candidates for a role. "Competency-based" means mapping questions to specific skills and behaviors. "Evidence-based" means using behavioral and situational questions. In the skill, a behavioral question takes the form "Tell me about a time..." and a situational question takes the form "How would you handle...".

For the analyst opening, the manager would fix one question set for every applicant, tie each question to a skill such as problem-solving, and phrase the questions in those two forms.